People who connected Claude Desktop with a Claude API key or a Console sign-in, and had not chosen a model, stopped getting the newest one automatically on 2026-12-08. They got the same default as Claude Code in the terminal. Personal model choices and administrators' model lists stayed as they were. Listed under the third-party (3P) changes of v18.57950.1, this was a change to the default model.